**Python snippet: set one limit, drop another**

*Need an Anthropic Python SDK example. Workspace RPM to 2,000, input token override gone, print what's left.*

Call `update` on the workspace rate limits resource of the Rate Limits API. The client reads your Admin API key from `ANTHROPIC_API_KEY`:

```python
client = anthropic.Anthropic()

entry = client.organization.workspaces.rate_limits.update(
    "rlt_01NwFawrTvAijwqn8AjKVBPS",
    workspace_id="wrkspc_01JwQvzr7rXLA5AGx3HKfFUJ",
    limits=[
        {"type": "requests_per_minute", "value": 2000},
        {"type": "input_tokens_per_minute", "value": None},
    ],
)

for limit in entry.limits:
    print(f"{limit.type}: {limit.value}")
```

The first argument is the group's `rate_limit_id`; substitute your organization's own. The method returns the group's entry, whose `limits` items carry `type` and `value` for the overrides that remain. Expect the change to take effect within about an hour. Claude Platform on AWS doesn't support setting workspace limits.